**Q: I keep hearing that Claude can sit in on video calls now. Is that a real product, and when did it come out?**

It is real. Anthropic introduced Claude Meetings on November 12, 2026, as a beta. The feature lets Claude join a video call as a visible participant, so the people on the call can see that it is there. Once in the call, Claude follows the conversation and can start on work while the meeting is still going. Anthropic's announcement summed up the idea this way: "Add Claude to your video call and get the work started while you talk."